Removal of the first install, in a certificate option change on an MCP tunnel in Claude Enterprise, works the same way whether it happens early or at the end. You remove the install using its own name and directory. As part of that removal, an Owner (a person with the Owner or Primary Owner role) revokes the first install's certificate authority (CA), but only if nothing else uses it.